The README of Anthropic's `browser-use-demo` quickstart carries a warning about prompt injection, which it states for Claude generally without naming a model version. It says that in some circumstances Claude will follow commands found in content even when they conflict with the user's instructions. Instructions on webpages or inside images, for example, may override what the user asked for or cause Claude to make mistakes. The README suggests taking precautions to isolate Claude from sensitive data and actions.